**Q: How do I switch on automatic history summarization in the Anthropic Python SDK? And should I, on Opus 4.6?**

Use the `compaction_control` parameter with `tool_runner`, the SDK's runner for tool-using agents. The Claude Cookbook of November 24, 2025 enabled it like this, with Anthropic SDK 0.74.1 or later and Python 3.11 or higher:

```python
compaction_control={
    "enabled": True,
    "context_token_threshold": 5000,
}
```

`context_token_threshold` is the token count at which the history gets replaced by a summary; 5,000 was a demonstration value. On Opus 4.6, the recommendation is server-side compaction, which manages context automatically with no SDK-level configuration. SDK-based compaction fits when you run an older model or want a different, cheaper model to write the summaries.